**`proof_pack.py`**

`proof_pack.py` is the Code Modernization plugin script that builds the proof pack, the verification record of the `/code-modernization:modernize-verify` command. Claude runs it after writing `test-runs.json`:

```
python3 "${CLAUDE_PLUGIN_ROOT}/scripts/proof_pack.py" $system $module
```

Here `$system` is the system's name, and leaving out `$module` covers all modules. The script writes `analysis/$system/VERIFICATION.md` and `VERIFICATION.json`. An exit code of 1 only means "not PROVEN".